**Listing scheduled meetings is just a read, so I assume Zoom MCP handles that and REST is only for writes?**

No. According to the `zoom-mcp` skill in the Zoom plugin from Anthropic's knowledge-work-plugins repository, listing scheduled meetings deterministically belongs to the Zoom REST API, even though it changes nothing. The skill assigns four operations to REST rather than to Zoom MCP (Model Context Protocol): creating a meeting, rescheduling or updating a meeting, listing scheduled meetings deterministically, and deleting a meeting or an occurrence. Zoom MCP does offer semantic search across meetings, but the current surface exposes no deterministic list tool. The dividing line is therefore meeting CRUD versus meeting content, not reads versus writes.